**Q: Someone tried to remove a file from a Claude project and it didn't go through. Does that leave any trace I can pull from the API?**

It does. The Claude Compliance API activity feed, `GET /v1/compliance/activities`, has an activity type called `claude_project_file_deletion_failed`, which is recorded when a request to delete a file from a Claude project fails. The record carries `claude_project_id`, so you can tell which project was involved. The file that survived is named in `claude_file_id`, a tagged ID such as "claude_file_01HX...". That second field is optional and can be null, so your code should handle records that don't identify the file. To fetch only these failures, filter by type:

```
GET /v1/compliance/activities?activity_types[]=claude_project_file_deletion_failed
```